**Go errors `unrecognized import path` and `The egress proxy does not look this Go module up`**

When a Go dependency won't download in a Claude Code cloud session and the output shows `unrecognized import path` or `The egress proxy does not look this Go module up`, look at where the module is hosted and how the cloud environment is configured. These messages can come from `go get` when the module sits on a less common host, such as `go.example.com/mylib`, and the environment is Anthropic-hosted with its network access set to **Limited**.